**Comparing hiring options in a sample agent report**

The anthropics/claude-cookbooks repository includes a chief of staff agent example built with the Claude Agent SDK. One of its sample outputs is `claude_agent_sdk/chief_of_staff_agent/output_reports/hiring_decision.md`, a budget impact analysis for TechStart Inc, a made-up company. All of its numbers are sample data. The question it studies is whether to hire 3 senior engineers.

Hiring three US senior engineers at once is the baseline. Four alternatives are set against it, each with a recommendation score out of 10. The table below adds those scores to the report's cost-benefit summary. Runway impact is the change in how many months the company's cash lasts.

| Option | Monthly cost | 12-month total | Runway impact | Velocity | Risk | Score |
|---|---|---|---|---|---|---|
| 3 senior (US) | $65K | $909K | -9.7 mo | 100% | Medium | baseline |
| Staggered | $65K* | $909K | -7.2 mo | 85%** | Low | 9/10 |
| Contractors | $72K | $864K | -10.8 mo | 90% | Medium | 6/10 |
| 2 senior + 2 junior | $64K | $899K | -9.5 mo | 87% | Low | 7/10 |
| Offshore | $35K | $505K | -4.2 mo | 80% | High | 7/10 |

*Averaged over 3 months. **For the first 6 months, then ramping to 100%.

The highest-scoring option becomes the report's decision: "PROCEED with STAGGERED APPROACH and MILESTONE GATES". The recommendation lists must-have conditions and lays out four phases, a preparation phase followed by three phases of one hire each, with a gate attached to every hire. Success metrics are divided in two, with financial measures reviewed monthly and engineering measures reviewed bi-weekly.